A consultancy is deploying the same ski-resort concierge for two clients, one through Amazon's cloud and one through Google's. Its setup guide says to pick a storage location, and neither environment offers the choice.

The setting in question is workspace geo, which controls where data is stored at rest and where endpoint processing such as code execution occurs. It isn't configurable on either platform, so the step can be dropped.

On Claude Platform on AWS, Claude Managed Agents sessions run with an effective workspace geo of `"us"`, currently the only available value. On Claude Models on Google Cloud (Anthropic managed), every workspace uses `"us"`, and the **Workspace geo** field doesn't appear in the Claude Console.

Where the model runs is a separate setting. Both platforms accept the per-request `inference_geo` parameter, `"us"` or `"global"`, on Claude 4.6 and later models.